Kwame maintains a shared repository of team conventions, including several skills stored in its `.claude/skills/` folder. When he works in a product repository, he has been copying those skill folders over by hand, and the copies keep drifting out of date.

Copying is unnecessary since Claude Code 2.1.32, released February 5, 2026. That version began automatically loading skills defined in `.claude/skills/` inside additional directories, meaning folders added to a session with the `--add-dir` flag.

From the product repository, Kwame starts Claude Code and points it at the shared folder:

```bash
claude --add-dir ../team-conventions
```

The skills in `../team-conventions/.claude/skills/` are then loaded for the session. `CLAUDE.md` files in added directories are handled differently: loading those, added in 2.1.20 (January 27, 2026), requires setting `CLAUDE_CODE_ADDITIONAL_DIRECTORIES_CLAUDE_MD=1`.